**Starter text for a Claude Fable 5.1 summarization prompt? We compact in our own backend.**

Anthropic's recommended instruction for client-side compaction, where your code swaps a long history for a summary, opens with these two sentences:

```text
Summarize the transcript inside <summary></summary> tags. Include relevant information in the summary such that this conversation will be continued by a new context window without needing to redo work or be reprovided with relevant constraints or context.
```

The first sentence fixes the output format. The second sets the standard: a new context window that sees the summary should pick up where Claude Fable 5.1 left off, with no repeated work and no need to be told the constraints or context again. The full prompt then lists six kinds of content to preserve and says how to weight user and assistant text.